**Q: I'm parsing `claude_code_user_marketplaces_updated` events from the Compliance API and never get anything in `new_value` or `previous_value`. Is my parser broken?**

Your parser is probably fine. On the `claude_code_user_marketplaces_updated` activity, which `GET /v1/compliance/activities` returns when a user's Claude Code plugin marketplace selections change, both `new_value` and `previous_value` are withdrawn and never populated. They remain in the schema as optional, nullable strings, but you should not build logic on them. Use the other fields instead: `keys_written_count` for selections added or whose source changed, `keys_deleted_count` for selections removed, and `deleted_all` for a one-request removal of everything. Be careful not to confuse this type with `claude_code_user_plugins_updated`, where fields of the same names do report a single plugin's enabled state.